**I thought adding columns to a Claude Docs table needed a mouse. Is there really no keyboard way?**

There is one. In a table cell, press Shift+F10 (Fn+Shift+F10 on a Mac laptop), or the Menu key on a Windows keyboard that has one. A menu for adding or deleting rows and columns opens with focus on its first item, and screen readers announce it as "Cell actions."

Move with the Down and Up arrows, and choose with Return (Enter on Windows) or Space. Escape or Tab goes back to the cell. After you insert a row or column from this menu, Cmd+Y (Ctrl+Y on Windows) inserts another one.